**Will I just get a red flag, or something I can act on?**

*I've used scanners that say "suspicious activity" and leave me to work out the rest. Is risk detection in self-hosted Claude Managed Agents like that?*

A finding gives you more than a label. When risk detection, the daily review of agent sessions by Claude, flags something, each finding has three parts: what the agent did, the evidence, and a recommended fix.

The recommended fix is one reason to use the feature, since it suits teams that want to know how to fix a risk. Read the evidence before you change anything, because Claude can flag a session by mistake.